Organization settings > Billing is the place to resubscribe to the Claude Team plan. When an organization's Team plan access is no longer active, an organization owner can navigate there and subscribe again. The same page is also where an Owner updates the payment method for the Team plan.